Pinned comments, left by clicking any point on a page, are how reviewers respond to work shared through a review link. To produce such a link for a Claude artifact, the user says "add dot. feedback to my artifact", and Claude then creates one that can be passed along. This behavior is what the Claude marketplace listing for the dot. plugin describes, and it states that anyone who receives the link is able to comment.